Chess Analysis is a plugin listed in the Claude marketplace at claude.com/marketplace/plugins/chess-analysis. It reviews chess games that are already finished. The user pastes the completed game, and Claude has Stockfish, a chess engine, check every move. The listing sums up the aim in one line: "Paste a finished chess game and see where it turned."